**Does `x-should-retry: false` mean I must stop?**

A Plugins API upload on Claude Platform came back as a 500 with `x-should-retry: false`. I've always read that header as "give up." So I shouldn't resend the create or list versions?

**Answer:** You should still run the check. On that response, the header only warns against repeating the request without checking what was stored. Both checks apply: for Create a plugin, resend the create and interpret the response, and for Create a version, list the newer versions and resend only if none is yours.

A different rule covers `registration_pending`, where files were stored but skill registration did not finish. If your repeat upload also returns that error with `x-should-retry: false`, stop and contact support with the `request_id`.